**If my agent on the Claude API takes twice as many turns, does the task cost twice as much?**

Expect closer to four times. The cost of an agentic task grows with roughly the square of its turn count. The cause is resending: every turn includes the system prompt, the tool definitions and all prior turns. Extra turns therefore hurt in two ways, because you make more requests and each later request is longer than the one before. Treat the square as an approximation and measure your own workload. This growth is one reason to think in cost per completed task: a model with a higher sticker price can come out cheaper if it finishes in fewer turns. Prompt caching softens the effect by repricing the repeated input.